**Q: We run an internal approval process before any tool goes into a Slack channel. Can our own software switch Claude on once a channel is approved, or does an admin have to click through settings every time?**

Your software can do it. The Claude Tag API lets your own systems set up Slack channels for Claude, turn Claude Tag on or off in a channel, set the channel's instructions and model, and check which settings apply. An approval workflow that turns Claude on in each channel it approves is a typical use. Two conditions apply: the Claude Tag API is in beta, and it is available to organizations on a Claude Enterprise plan.